Data retention affects how `/claude-api build-eval` values production inputs for a Claude app. An eval exists to measure whether a change such as a model migration, prompt rewrite or new tool helped. If it is built on data the user cannot keep, it cannot be re-run next quarter. The workflow rates such an eval as worse than a synthetic one that can be re-run, even though production transcripts otherwise rank highest in fidelity and synthesized inputs rank lowest.